Federation rules, rather than federation issuers, are the tool for telling Google Cloud workloads apart in Workload Identity Federation (WIF) for the Claude API. A rule matches claims in an incoming identity token and targets an Anthropic service account. The issuer cannot serve as the dividing line, since one registration of `https://accounts.google.com` already spans Cloud Run, Compute Engine (GCE), Cloud Functions, App Engine, and Google Kubernetes Engine (GKE) with Workload Identity. GKE pods that use the cluster's own OIDC issuer with a projected `serviceAccountToken` volume follow a separate pattern with a cluster-specific issuer.